**Q: Some session tokens hitting our service have no email and no account ID at all. Are they broken? We run Claude Code in a self-hosted environment.**

They may come from sessions that your organization's service identity created rather than a user; Claude Tag channel sessions start that way. In Claude Code self-hosted environments (public beta on Team and Enterprise plans), those tokens carry an `agent:` subject in `act.sub`, in the form `agent:<id>`. They omit four claims: `act.email`, `ccr:account_id`, `account_email`, and `account_uuid`.

Check `act.sub` to tell the cases apart. Treat a session as user-created only when `act.sub` has the `user:` prefix, rather than testing whether identity claims are absent. Email can be missing from user-created sessions too.